**The shape of an image request in the Claude API**

Images are a supported input for Claude models in the Claude API. A picture and a written instruction travel in one user message, so a single call can ask for a description of a photo or a sonnet inspired by it. This passage describes how such a message is put together, using the Python example in the Claude Cookbook image tutorial published on March 3, 2024.

The message has the role `user`, and its `content` is a list of blocks. A block is a dictionary whose `type` says what it holds. The image block has the type `image` and a nested `source` with three fields. Its `type` is `base64`, meaning the picture's bytes have been encoded as text. Its `media_type` names the format, which is `image/jpeg` for the tutorial's JPEG files. Its `data` is the encoded string.

In the tutorial, the image block opens the list and the text block with the instruction follows it. Below, `base64_string` holds the encoded JPEG.

```python
from anthropic import Anthropic

client = Anthropic()

message_list = [
    {
        "role": "user",
        "content": [
            {
                "type": "image",
                "source": {"type": "base64", "media_type": "image/jpeg", "data": base64_string},
            },
            {"type": "text", "text": "Describe this image in two sentences."},
        ],
    }
]

response = client.messages.create(model="claude-opus-5-5", max_tokens=2048, messages=message_list)
```

Sending the message with the Anthropic Python SDK takes two steps. `Anthropic()` creates the client, and `client.messages.create` receives three arguments: the model `claude-opus-5-5`, a `max_tokens` of 2048, and the list of messages.